**Q: Is 0xDAF $35 million in cash handed out to lots of open-source projects?**

Not quite. The Defender Advantage Fund (0xDAF), which Anthropic launched on August 21, 2026, provides $35 million in Claude credits, and it goes to organizations helping open-source maintainers secure their software. Anthropic said it was starting with a small number of larger pilot grants to learn what works and scales best, and that it would share details on initial recipients in the coming weeks. Its rationale is that some of the world's most widely used programs run on open-source software, yet these projects are often maintained by volunteers or nonprofit foundations, who may lack the resources or personnel to defend them comprehensively.